**Where to publish a plugin you built**

Lucas, an independent recruiting consultant, has built his own package of skills and slash commands for Claude and wants others to find it. His first idea is to propose it as a change to Anthropic's GitHub project of role plugins.

That is the wrong route. Pull requests to the anthropics/knowledge-work-plugins repository are not actively maintained, and the repository only hosts Anthropic's own plugins. Its `.claude-plugin/marketplace.json` file is not the list of all Claude plugins. To publish your own plugin, you submit it at claude.ai/directory/manage.

So Lucas skips the pull request and submits his plugin at claude.ai/directory/manage. The repository's README points people who want to find plugins to a separate address, claude.ai/plugins.